When visibility suddenly jumps, the useful thing to know is which events caused it. A user can ask Claude "What caused this spike in mentions?" to help identify those events quickly. The claim comes from the Claude marketplace listing for Brand24, an app that brings social listening insights from the user's Brand24 data into Claude conversations.